**Q: Streamed web fetch result in the Claude Messages API: how do I pair it with the call that produced it, and where's the page text?**

Match on IDs. The `web_fetch_tool_result` block has a `tool_use_id` equal to the `id` of the earlier `server_tool_use` block, which represents Claude's call to the web fetch tool. In this example both are `srvtoolu_xyz789`.

The fetched content is already inside the result's `content_block_start` event:

```sse
event: content_block_start
data: {"type": "content_block_start", "index": 2, "content_block": {"type": "web_fetch_tool_result", "tool_use_id": "srvtoolu_xyz789", "content": {"type": "web_fetch_result", "url": "https://example.com/article", "content": {"type": "document", "source": {"type": "text", "media_type": "text/plain", "data": "Article content..."}}}}}
```

Note the two nested `content` keys. The outer one is the `web_fetch_result` with the `url`, and the inner one is the `document`. For this text page, the content is at `content_block.content.content.source.data`.